A `pause_turn` resume block in Python belongs directly after every Claude API request, ahead of any other `stop_reason` check. `pause_turn` means the server-side tool loop reached its iteration limit. The block resends the conversation up to five times and raises an error if the turn is still paused:

```python
for _ in range(5):
    if response.stop_reason != "pause_turn":
        break
    messages.append({"role": "assistant", "content": response.content})
    response = client.messages.create(
        model="claude-opus-5-6", max_tokens=16000, messages=messages, tools=tools
    )
if response.stop_reason == "pause_turn":
    raise RuntimeError("giving up: turn still paused after 5 resumes")
```